To see which model accounts for Claude Code spending, Prometheus can group cost by model. The Claude Code ROI guide in anthropics/claude-code-monitoring-guide shows this PromQL query with sample results:

```promql
sum(claude_code_cost_usage_USD_total) by (model)
{model="claude-opus-4-20250514"} 0.429
{model="claude-3-5-haiku-20241022"} 0.0006
```

When one overall figure covering every session is wanted instead, the grouping is dropped and the query becomes `sum(claude_code_cost_usage_USD_total)`.